`Token exchange failed` is an error that Claude Desktop on 3P can show while connecting to Claude Models on Google Cloud (Anthropic managed), which is the Claude API operated by Anthropic and billed through Google Cloud. It concerns the OAuth client that in-app Google sign-in relies on, where a user clicks **Sign in with Google Cloud** and signs in through a browser. The thing to verify is the pairing of two configured values: the OAuth client secret has to belong to the OAuth client ID.